"Zoom retired JWT, so do we have to rip out our signing code?" Marek, who maintains an embedded video feature for a fitness studio, asks this after hearing about a deprecation.

He should keep it. The bot authentication reference in the Zoom plugin, found in Anthropic's knowledge-work-plugins repository, calls this mix-up "the #1 source of confusion." Two different things share the name JWT (JSON Web Token).

The JWT App Type is a Zoom app type for REST API authentication. It is deprecated and has migrated to Server-to-Server OAuth. The JWT signature is a token generated with SDK credentials to authenticate the Meeting SDK, and the reference marks it "Still required and NOT deprecated."

Since the App Type deprecation does not affect the Meeting SDK, Marek's joins still need their JWT signatures.